**Q: After years of REST work I read 403 as "missing permission." Any exceptions to that on Claude's Compliance API?**

There are two. In general a Compliance API 403 means that a valid key lacks a scope the endpoint accepts, but these requests can fail for other reasons:

1. **A flagged message read on the Safety Cases API.** Its 403 can have other causes and different messages.
2. **A project or file delete on a project in the new projects experience.** Organization settings can refuse the delete. That response usually carries an error code, and error codes are returned in `error.details.error_code`.

For these requests, inspect the error code and message before creating a new key. A scope failure reads `Missing required scopes.` and lists the key's scopes after `Got:`.